`allowed_inference_geos` and `default_inference_geo` are the two Claude Platform workspace settings to edit when moving a workspace off the US-only configuration it received from the legacy global routing opt-out migration. Add `"global"` to `allowed_inference_geos`, the list of geographies the workspace may use for inference. Then set `default_inference_geo`, the fallback for requests that omit `inference_geo`, to `"global"`. Global routing offers better performance and availability.